# Worked example: planning a Claude API cost pass

Suppose a team runs a question-answering service on the Claude API. The dollar figures below are illustrative.

**Profiling.** The team first looks at where the cost sits, expecting most levers to be irrelevant. Anthropic's cookbook example set that expectation: tool search, context editing, compaction and code execution all failed to earn a place there, because the schemas were small, the loops were short and no numeric work existed. Its closest contenders on cost each dropped a correct answer.

**Shortlist.** Ranked by expected savings, the team's candidates are a cheaper model, lower effort, and prompt caching. The ranking tells them all three are worth including and where to spend eval budget. They apply them in a different order: caching (a free win, with no quality cost), then effort, then the model.

**Caching.** They send the sample sequentially and start measuring at request two. Measuring a cold cache would let the 1.25x cache writes dominate and make the saving look like a loss.

**Effort.** Effort is a tradeoff, so it needs an eval. The team freezes 25 real requests, inside the 20-30 range for a minimal eval. A script runs them through one configuration, saves each output with `response.usage`, and reports pass rate and cost per task. Looping it over four configurations at a baseline of $0.04 per task gives this estimate:

```
inputs × configs × baseline cost per task
25 × 4 × $0.04 = $4.00
```

That figure covers one pass over the four configurations, and repeated trials add to it.

**An uncovered path.** The service also has a summarization route that none of the 25 requests touch. The eval cannot validate anything there. Caching on that route is reported as measured on cost only, and the effort and model changes for it stay unapplied.